**Do AWS's token generator libraries make both kinds of Bedrock API key?**

*I assumed the libraries could do everything that the console does.*

The libraries are a route to short-term tokens. Bearer tokens for Claude in Amazon Bedrock, which AWS calls Amazon Bedrock API keys, come in two types: short-term and long-term. The Amazon Bedrock console generates either type. For a short-term token you have a second option, one of AWS's token generator libraries.

So if you need a long-term token, use the console, and keep in mind that AWS recommends long-term tokens only for exploration. The API keys page of the Amazon Bedrock User Guide has the instructions for generating tokens.